**We run the MCP tunnel with Docker Compose, not Kubernetes. Where do my custom images with the forward proxy's CA get configured?**

They go in the `.env` file. A Claude Enterprise MCP tunnel on Docker Compose has one variable per image: `PROXY_IMAGE` points to `tunnel-gateway`, and `TUNNEL_CLIENT_IMAGE` points to `tunnel-client`. Write each value as a repository plus a digest:

```text
PROXY_IMAGE=<repository>@<digest>
TUNNEL_CLIENT_IMAGE=<repository>@<digest>
```

Change only the variables for images that you built with the forward proxy's certificate authority (CA), and use the digests of your own builds. Then sign in to your registry on every host that runs the stack. If you haven't written this install's files yet, note each repository and digest for later.